An IT administrator is asked whether the company should let employees use a data agent in Claude. Her first question is which business systems it could reach, and who decides.

For Coefficient SuperAgent, listed in the Claude marketplace, the admin decides. SuperAgent connects only to the systems that a company's admin approves. The listing names examples of such systems: Salesforce, HubSpot, NetSuite, QuickBooks, Snowflake, Databricks and Tableau. These names are given as examples ("such as"). If the administrator approves Salesforce and Snowflake but not NetSuite, SuperAgent connects to the two approved systems and not to NetSuite.